### `NotebookEdit` tool output (Python Agent SDK)

`NotebookEdit`, the Python Agent SDK tool for editing Jupyter notebook cells, returns the written source as `new_source` and, for replace and delete, the previous source as `old_source`. It also returns `cell_id` when available, `cell_type`, the notebook's `language`, `edit_mode` and `notebook_path`. `original_file` and `updated_file` hold the notebook content before and after the edit. The `error` key is an empty string, so check `ToolResultBlock.is_error` for failures.

```python
{
    "new_source": str,
    "old_source": str | None,
    "cell_id": str | None,
    "cell_type": "code" | "markdown",
    "language": str,
    "edit_mode": str,
    "error": str | None,
    "notebook_path": str,
    "original_file": str,
    "updated_file": str,
}
```